`image_url` content parts in `user` messages work in the Claude API's OpenAI SDK compatibility layer: the `url` sub-field is fully supported, while `detail` is ignored. String content and `text` parts are fully supported as well, and the message's `name` is ignored. Two part types are rejected, since `input_audio` and `file` each return a 400 error.